**What `user.message` can and can't restart**

`user.message` gives work to an agent in Claude Managed Agents (beta), whether the work is the opening task or a later one. The Python call has the same shape both times:

```python
client.beta.sessions.events.send(
    session.id,
    events=[
        {
            "type": "user.message",
            "content": [{"type": "text", "text": "Summarize the repo README"}],
        },
    ],
)
```

The event has one limit. A session that went idle with a `stop_reason.type` of `budget_reached` won't resume on a `user.message` or on any other event you send. Changing the budget to a value above the consumed list cost, or removing it, resumes the work.